Once a research project is under way, its landscape changes in four ways: the researcher has learned from early experiments, new papers have come out, technology has moved forward, and the original assumptions have been put to the test. For those reasons a plan made 2 years earlier is rarely the one to follow at a decision point, since there will be a better alternative. This is the view of Decision Tree Navigation, a skill in Anthropic's bio-research plugin, which adds that most trainees should give more time to their project's decision tree.